**Decision guide: columns, statistics and format in the comps-analysis skill**

Anthropic's anthropics/financial-services repository includes a comps-analysis skill that directs Claude through several choices when building a comparable company analysis.

*Which columns come first?* The starting set is Company, Revenue, Revenue Growth (year over year), Gross Profit (revenue less cost of goods sold), Gross Margin (gross profit / revenue), EBITDA (earnings before interest, tax, depreciation and amortization) and EBITDA Margin (EBITDA / revenue). Context decides whether Revenue is quarterly, annual or LTM (last twelve months).

*Which columns are worth adding?* Industry and purpose decide:

- If seasonality matters, show both quarterly and LTM figures.
- For capital-intensive or SaaS businesses, add Free Cash Flow (FCF).
- To measure cash generation efficiency, add FCF Margin.
- For mature, profitable companies, add Net Income.
- Where depreciation and amortization (D&A) vary between businesses, add Operating Income.
- In asset-heavy industries, add CapEx metrics.
- For SaaS specifically, add Rule of 40.
- For advanced quality of earnings analysis, add FCF Conversion.

*Does a column get summary statistics?* It does if it is a comparable metric: Revenue Growth %, Gross Margin %, EBITDA Margin %, EPS, EV/Revenue, EV/EBITDA, P/E, Dividend Yield % or Beta, where EV is enterprise value. Size metrics go without. Revenue, EBITDA and Net Income depend on company scale, and Market Cap and Enterprise Value cannot be compared across companies of different sizes.

*Whose formatting wins?* An explicit preference from the user outranks everything. Next comes the formatting of an uploaded template file, then a company or team style guide. The skill's suggested defaults are used only when none of the other three is provided.